During an AWS cleanup, an operator for a fitness-class scheduling assistant spots IAM roles for Anthropic that seem idle and proposes trimming the set to the ones in use.

All of them belong there. Each setup of an Enterprise Frontier Safeguards (EFS) customer-held bucket on Claude Platform includes seven roles, whether used or not: ingest, read, maintenance, media-erasure, verify, transcripts and review. Having the full set means that a later decision about what to keep in the bucket requires no update to the setup.

Two of the roles have limits worth knowing. The transcripts role writes, lists and permanently deletes objects under `transcripts/`, yet it cannot read a transcript. The review role cannot read a transcript either, and it cannot write, change or delete the company's responses. The operator keeps the roles and their policies as applied.